# How to undo a mod's look in the Claude Desktop app's Code tab

A Claude Code mod is a plugin with code, and it can recolor the Desktop app's Code tab or restyle its messages. Order matters when removing colors, because a mod that is still on can set them again. Turn the mod off before anything else.

## Step 1: Turn off the mod

The method depends on where the mod came from.

| Origin | What to do |
| :- | :- |
| Claude wrote it | Move its directory out of the mods folder of the session where Claude wrote it |
| You placed it under `~/.claude/skills/` | Move its directory, such as `~/.claude/skills/paper/`, to somewhere outside `~/.claude/skills/` |
| You installed it | Disable or uninstall its plugin from **Manage plugins** in the Desktop app |

If **Manage plugins** doesn't appear and you have the CLI, you can disable or uninstall a marketplace plugin from your shell.

## Step 2: Start fresh

Begin a new local session in the Code tab.

## Step 3: Clear leftover colors

Should the colors still show, open **Settings** from the Code tab and type `code appearance` in its search. Open the result, then choose **Remove colors**.

## Removing a message style

Consider a message-style mod that you tried by saving `hooks/register.js`, `.claude-plugin/plugin.json`, and `hooks/hooks.json` in `~/.claude/skills/bubbles/`, turning off other mods that call `$.theme.set`, and sending a message in a new local session. To take that style off, move `~/.claude/skills/bubbles/` out of `~/.claude/skills/` and start a new session.